A developer looking for a recent Anthropic change should first decide which product it touches. Claude Code changes are logged in the `anthropics/claude-code` GitHub repository, in its CHANGELOG.md. News about Claude Apps has its own release notes in the Claude Help Center. Anything that affects the Claude API, the client SDKs, or the Claude Console belongs to the Claude Platform release notes, which list the newest entries at the top.